**Q: What counts as a valid path for a memory in the Anthropic Terraform provider? I'm generating them from a script and want to validate up front.**

For `anthropic_beta_bedrock_memory`, the resource for a text document inside a memory store, the required `path` looks like `/projects/foo/notes.md` and follows these rules:

- It starts with `/` and has 1 to 20 segments.
- No segment can be empty, `.` or `..`.
- It is at most 1,024 bytes long.
- It is in Unicode Normalization Form C.
- It contains no control characters, no format characters, and neither of the line and paragraph separators U+2028 and U+2029.

Paths are also case-sensitive, so `/projects/foo/notes.md` and `/projects/foo/Notes.md` are different paths.